To keep a catalog of 100+ tools from entering context all at once, the voice agent platform Vapi has Claude look tools up through tool search instead of receiving all their definitions in advance. On any given turn, the context takes in just the tools that are relevant to it. This is how Composer works, the Claude-powered Vapi assistant that also draws on more than 10 skills.